Creating, reading, updating, deactivating or deleting users through Zoom's SCIM2 API, and creating, reading, updating or deleting groups, all sit under a single classic OAuth scope. Its listed APIs are Create a user, Get a user, List users, Update a user, Deactivate a user, Delete a user, Create a group, Get a group, List groups, Update a group and Delete a group. The Zoom plugin's oauth skill gives this scope as `scim2`, with the description "Call Zoom SCIM2 API".